The `demos` directory of anthropics/claude-code-playground, a GitHub repository maintained by the Anthropic DevRel team, holds what its README calls "art-of-the-possible" demos. Each demo presents a result together with the story of how that result was made. The stated point is to show what Claude did and how the DevRel team prompted it. The repository as a whole is not an official Anthropic product, and its entries are provided as-is, with no support and no guarantee that they still work.